**One event for both a successful and a failed ending**

Picture two Claude Managed Agents sessions: one completes its work and ends, and the other ends because of an error. Neither can be used again, and the change cannot be reversed. Both emit the same status event, `session.status_terminated`. A metrics job that counted each occurrence as a failure would overstate the failure rate, because the event alone doesn't separate the two outcomes. It is reliable as a signal to stop using that session.